**Someone at a meetup told me pre-warming the prompt cache on the Claude API is free speed. Our traffic runs steadily around the clock. Worth doing?**

It isn't free, and on your traffic it gains nothing. Pre-warming belongs to a group of three prompt caching levers, along with a longer cache duration and keep-alives. All three target one specific wait: the slow first request after a quiet spell. All three are billed as well.

A workload with steady traffic has no quiet spell to cover, so you would pay for no improvement. The same holds for a workload whose cached prefix is short. These levers fit an application with a long prefix and gaps in its traffic, such as an internal tool that sits idle overnight.